**We finished documenting automations, integrations, team workflows and switching costs for our ten biggest accounts, like Anthropic's Founder's Playbook suggests. Now I'm staring at the results. What's the next move?**

What you have is the guide's workflow integration audit of your top ten customers, and the next step is to ask Claude to identify the patterns across the group. The Playbook's Scale stage chapter points to two questions.

First, which types of integration create the deepest lock-in for your specific product? Lock-in here means how hard the product is for a customer to leave. Second, what could you build or enable to deepen integration for customers who are currently at the surface, meaning those whose integration with your product is still shallow?